**Should I add `offline_access` to the Linked billing scope on day one, or is plain `billing:attribution` enough?**

The scope for Linked billing, part of the Claude Platform OAuth beta, is `billing:attribution`. To receive a refresh token as well, ask for `billing:attribution offline_access`, which requires **Offline access** to be turned on for your app. Whether you need a refresh token depends on how your back end bills, so settle that question first.

Timing matters because of customers who are already linked. A connection ties a customer's Claude organization to one of your user profiles. If you add `offline_access` for a linked customer, the result is a new connection that replaces the earlier one.